# Troubleshooting: a Claude Code setting seems to be ignored

**Symptom.** You added a key to a Claude Code settings file and nothing changed.

**First check.** Each key has a scope, meaning the files it can go in. The possibilities are user (`~/.claude/settings.json`), project (`.claude/settings.json`), local (`.claude/settings.local.json`), managed (deployed by your organization), and the global config file `~/.claude.json`. The cases below come from a scope mismatch or a removed key.

**Remote MCP servers from `managedMcpServers` do not show up.** This key gives every user remote MCP servers in addition to those they add themselves, and it works only from managed settings. Ask your administrator to deploy it.

**Plugin suggestions still come from unwanted marketplaces.** `pluginSuggestionMarketplaces` picks the marketplaces that may surface plugin install suggestions in `/plugin`. It is managed only too.

**Plugin configuration answers in the repository are not used.** `pluginConfigs` stores what you answered in a plugin's configuration dialog. It belongs in user or managed settings, not in project or local files.

**Pressing `←` still backgrounds the session and opens agent view.** The key that turns this shortcut off, `leftArrowOpensAgents`, is a global config key. Move it from settings.json to `~/.claude.json`.

**`Ctrl+E` no longer explains a shell command at a permission prompt.** Version 2.1.257 removed that explanation, and the global config key `permissionExplainerEnabled` was removed with it.

**A read exemption has no effect.** `permissions.blockReadsExemptPaths` exempts folders or files from the block set by `permissions.blockReadsOutsideWorkingDirectories`, but it is host only. Pass it with the `--settings` flag, the Agent SDK's `settings` option, or the SDK's `applyFlagSettings()` method.